Priya runs security operations at a logistics firm on Claude Enterprise. Her team wants every employee prompt screened by their own checking system before Claude sees it, but her director will not approve a rollout of any feature still labeled beta. She needs to know whether that label still applies.

It does not. Anthropic announced in the Claude changelog that inference hooks are now out of beta for Claude Enterprise organizations. Inference hooks are the feature that checks prompts before they reach Claude: each governed prompt goes to an AI security server run by the organization or its security vendor, and inference waits for that server's allow or deny verdict. The changelog entry lists the department as Security and the account type as Enterprise, so Priya can tell her director that the announcement covers their plan.